**Letting a tool clean up its generated plugin directory**

Some tools write a Claude Code plugin into a directory that they later remove or overwrite. That is allowed after the tool's command exits, provided Claude Code has placed its own copy of the files in the plugin cache. Under this arrangement the plugin version is a product of hashing those copied files, which means a re-run with unchanged output is seen as current. The setting that gives this behavior is `"mode": "copy"` on a `command` plugin source in `marketplace.json`, and it also applies when `mode` is omitted.

```json
"source": {
  "source": "command",
  "command": "my-tool claude-plugin-path",
  "mode": "copy"
}
```